**Q: I just fixed something in how the Bedrock package of anthropic-sdk-typescript translates requests. Is there any reason to look at the other platform packages before I open the PR?**

There is. The repository's CLAUDE.md contributor file points out that the platform clients each resolve credentials and translate requests, "so they are copies as well." The comparison is with the SDK's stable and beta code, which the file describes as parallel copies: when you change one, you check whether its twin needs the same change. The platform clients, found in `packages/{aws,bedrock,foundry,google-cloud,vertex}-sdk`, are copies of one another in that sense, so your Bedrock fix may have a counterpart in the others.